**Q:** We already use the SDK's client-side fallback middleware and run a nightly job through batch processing. Migrating to the `fallbacks` field now. What has to change?

**A:** Remove the overlaps first. The `fallbacks` field turns on server-side fallback (beta), where the Claude Messages API itself retries a refused request on another model. A request that sets it can't be combined with any of these:

- batch processing
- a fallback credit token
- the client-side fallback middleware

For your live traffic, take the middleware out of any request that carries `fallbacks`, so that each request uses either server-side or client-side fallback. Your nightly batch requests must leave `fallbacks` off. Likewise, a request that sends a fallback credit token has to go without the field.